A colleague hands the developer of a wedding-planning app a how-to that she once followed in the Claude Console for running a model with 30-day retention. The app's seating-chart helper, however, calls Claude through Microsoft Foundry.

The model is one of Anthropic's Covered Models, which require 30-day data retention unless the customer qualifies to use them with zero data retention. Two procedures exist for using them with 30-day retention, and the colleague's is the wrong one here. On Foundry, the developer sets the Claude Console steps aside and follows the support article "Data retention practices for Covered Models":

https://support.claude.com/en/articles/15425996-data-retention-practices-for-covered-models

If the company would rather use the model with zero data retention, it asks its Anthropic account team whether it qualifies. That question is needed even when the Azure subscription has legacy zero data retention (Legacy ZDR).